**Two preparation steps for evaluating Claude**

Getting ready to evaluate Claude involves creating the cases to test it on and consulting Anthropic's advice on how to write them. Those are the two steps that the Claude Cookbook RAG guide's evaluation (July 2, 2024) treated as correct: developing test cases, then reviewing Anthropic's guide to developing test cases. Building a strong input prompt was not accepted as a replacement for the second step, since it left out consulting Anthropic's guide.